**Arguments and result of `client.beta.organization.external_storage.create`**

`client.beta.organization.external_storage.create`, called on an `anthropic.Anthropic()` client in the Python SDK, takes a `display_name` and a `provider_config` dictionary. It registers an Amazon S3 bucket for customer-owned storage in Enterprise Frontier Safeguards (beta). The returned object exposes the new record's `id` and its `status.type`. Authenticate with an `org:admin` access token in `ANTHROPIC_AUTH_TOKEN`, with `ANTHROPIC_API_KEY` unset.

```python
client = anthropic.Anthropic()

storage = client.beta.organization.external_storage.create(
    display_name="Claude retention",
    provider_config={
        "type": "aws",
        "account_id": "111122223333",
        "bucket_name": "acme-claude-retention",
        "region": "us-east-1",
    },
)

print(f"id: {storage.id}")
print(f"status: {storage.status.type}")
```